**I've set up the DoubleVerify plugin and can see its DV MCP tools in my Claude session. Can Claude call those tools straight away to pull Pinnacle data, with the skills being optional extras?**

No. The dv-reporting skill in the DoubleVerify (DV) plugin, which is marked Beta in the Claude marketplace, is not optional for this. Its instructions say it "MUST be loaded before calling any DV MCP tool." The skill is described as the required entry point for all DV Pinnacle data access on that surface. The instructions add that if DV MCP tools are present in the session, dv-reporting should be loaded first. The intended order is to load dv-reporting and then call the DV MCP tools.